Rashid, a freelance developer, hands longer jobs to Claude Code running in the cloud so his laptop stays free. He wants those remote runs to have the same extra tools he relies on locally, and he doesn't know where to declare them.

The tools come from MCP (Model Context Protocol) servers, and the answer depends on what kind of cloud work he starts. For a cloud session outside a project's threads, he commits a `.mcp.json` file to his repository. That is the JSON file in the project root listing servers under `mcpServers`, and a session with one repository loads it.

Cloud threads in a project take a different route: they use his claude.ai connectors instead. For those threads, the thing to set up is a connector, which he adds at claude.ai/customize/connectors.